**Should I page someone the moment `Pending` goes above zero?**

*Go monitor, self-hosted Claude Managed Agents. I treat that field as an error count.*

It isn't an error count, and a single non-zero reading is the wrong trigger. In the beta queue stats, `pending` (`Pending` in Go and C#) is the number of items that a worker has claimed but not yet acknowledged. The worker helpers acknowledge each item before they process it, so in normal operation the value stays near zero.

What deserves an alert is a sustained non-zero value. That pattern reveals a worker that stalled between claiming an item and acknowledging it, so have the monitor check that the value persists across readings.